The Claude Admin API has a set of endpoints that only Claude Enterprise (claude.ai) organizations can call: groups, custom-role reads, Claude Academy enrollments, the Spend Limits API, and the Plugins API. Three more are Enterprise-only and in beta: the Claude Tag API, the project tag endpoints, and the Claude Code Managed Settings API. The IP allowlist endpoints are also in beta, but they are open to both Claude Enterprise and Claude Console organizations.